# Decision guide: PIA REQUIRED or DPIA MANDATORY in privacy-legal triage

The `use-case-triage` skill, part of the privacy-legal plugin in Anthropic's claude-for-legal repository, separates two levels of assessment. PIA REQUIRED means a privacy impact assessment is needed. DPIA MANDATORY means a legal regime demands a data protection impact assessment. Three questions from Steps 2 and 3 sort an activity between them.

**Is the house trigger met?** The house trigger is the team's own criteria, stored under `## PIA house style` in `~/.claude/plugins/config/claude-for-legal/privacy-legal/CLAUDE.md`.

- Yes: the floor is PIA REQUIRED.
- No: PROCEED (no PIA needed) is not yet available. Some activities need a PIA whatever internal policy says, so Step 3 still runs.

**Is any applicable regime's mandatory trigger met?** For every regime under `## Regulatory footprint` in the same file, Claude is to research the assessment triggers currently in force. It cites the controlling statute, regulation or regulator guidance with pinpoint references and notes effective dates. A static checklist is ruled out because national and state regulators update their trigger lists regularly, and uncertain points are flagged for attorney verification instead of guessed.

- Yes, for even one regime: DPIA MANDATORY, or the equivalent regime-specific mandate. The house trigger result does not change this.
- No: check the strong indicators.

**Is a strong indicator present?** These warrant an assessment even where one is not necessarily mandatory:

- new technology, or novel use of existing technology
- children's data
- combining datasets that were not collected together
- data that could enable discrimination
- processing users would not expect
- lookalike audiences, cross-context behavioral advertising or other tracking-based ad-tech

A single indicator is enough. With no researched mandatory trigger, it raises the result to PIA REQUIRED, not DPIA MANDATORY, and it is flagged in the output. Step 4, the privacy policy conflict check, follows.